**Listing project attachments after listing chats**

A publisher's developer has working code that pages through chats on the Claude Compliance API with `after_id`. Next on the list is an inventory of projects and their attachments, and the same code does not fit.

The directory, project, and session endpoints paginate with an opaque `page` token instead of `after_id` and `before_id`. This group covers organizations, users, roles, role permissions, groups, group members, projects, project attachments, local and remote sessions, and session messages. Opaque means the token is copied as received and never edited or assembled.

For the inventory, the developer passes each response's `next_page` value, unchanged, as the `page` parameter of the following request. A malformed `page` token returns a 400 `invalid_request_error`, just as a malformed `after_id` does, but with a message specific to the endpoint.